**Inherited a job that calls `/v1/organizations/usage_report/messages`. What is it pulling?**

*The previous owner left no notes, and I'd like to know what data this covers before I touch anything.*

That path is the Usage API, the token-consumption half of Anthropic's legacy Usage and Cost API. It reports what your organization consumed, with breakdowns by model, workspace, and service tier. Four token categories are measured: uncached input, cached input, cache creation, and output. It also tracks usage of server-side tools such as web search.

The endpoint is part of the Admin API, so the job needs Admin API credentials; keys scoped to a single workspace don't work. It is supported for Claude Console organizations and isn't available to Claude Enterprise organizations. If you end up rebuilding the job, target the Usage and Cost Analytics API, which is in beta.